Picking one of five effort levels for a Claude API call is a two-builder job in the Java SDK. An inner builder holds the level, and the outer request builder receives the result. Anyone who looks for `.effort()` among the methods of `MessageCreateParams.Builder` will not find it there. The level, which can be `LOW`, `MEDIUM`, `HIGH`, `XHIGH` or `MAX`, lives inside an `OutputConfig` from the package `com.anthropic.models.messages`, and the request takes that object through `.outputConfig(...)`:

```java
import com.anthropic.models.messages.OutputConfig;

.outputConfig(OutputConfig.builder()
    .effort(OutputConfig.Effort.HIGH)  // or LOW, MEDIUM, XHIGH, MAX
    .build())
```